**What a Managed Agents session budget counts**

In Claude Managed Agents, the session budget is measured in money. It sets a dollar limit on spending, the limit is hard, and its scope is the session. The amount is written in cents, which makes "500" a cap of $5. Anthropic groups session budgets with output caps among the tradeoff levers, the controls that exchange cost for intelligence, as opposed to free wins such as prompt caching that leave quality untouched.